A spreadsheet of hand-copied rates drives the cost forecast for a startup that summarizes sports match reports with Claude Opus 5.5. It has cells for input and output only, and the developer now wants to estimate overnight bulk jobs and requests that reuse a long shared prompt.

The Claude Platform Pricing page carries the full price list, including batch discounts and prompt caching rates: https://platform.claude.com/docs/en/about-claude/pricing

For Claude Opus 5.5, per million tokens (MTok), input costs $4 and output $20. Batch API requests are 50% off input and output. A 5m cache write costs $5, a 1h cache write $8, and a cache read $0.20.

Cache reads need a row per model. They cost 5% of base input on Claude Opus 5.5, 2.5% on Claude Fable 5.2, and 10% on models without a listed exception, so the developer should look up each model.